A developer at a payments startup once wrote a script that could not find the first column of a file saved from Excel, although the header looked correct on screen. Before importing a similar file of address names into TRES Finance, he wants to know whether the same failure will occur.

The culprit in such cases is the byte-order mark (BOM) that Excel adds when saving CSVs. The `tres-import-contacts` skill, part of the TRES Finance plugin for Claude Code, accounts for it. It reads CSV files with Python's built-in `csv` module and opens them with this setting:

```python
encoding='utf-8-sig'
```

Without that encoding, the first header may appear as `\ufeffContact Name`, which does not match the "Contact Name" column that the skill is searching for.